Two similarly named warehouse tables can report the same metric at different grains, or levels of detail, and an analytics agent has to know which one to use. It also has to know which of two plausible sources is canonical for the headline metric, and which version of a field is right, as in the placeholder rule to use `[field_x_v2]` NOT `[field_x]`. Anthropic's warehouse analytics skill template, from the June 3, 2026 article "How Anthropic enables self-service data analytics with Claude", has placeholders for these three kinds of one-line rule plus about a dozen more "hard-won one-liners". They sit under the heading "Field Naming Gotchas".